Saying no to a HubSpot import costs the owner nothing essential, since the prospect list is delivered as an XLSX file. The import is its own decision and must be requested with the number of contacts and companies spelled out. Two earlier decisions also belong to the owner: a single pass to correct the customer profile ahead of list building, and sign-off on the list ahead of any copywriting. These gates govern the list-building step of the grow-pipeline skill in Anthropic's Small Business plugin.